Migrate first and upgrade afterward when Agent Skills code is written against SDK types for the Claude API's beta Skills responses, the ones with fields like `display_title` and `latest_version`. Only earlier SDK releases are typed to those shapes. A Java service in this position remains below 2.59.0, and a Go service below 1.68.0, until its code has moved off the `skills-2025-10-02` beta.